**Troubleshooting: a 400 error that gets blamed on model or platform support**

*Symptom.* A Python service calls the Messages API, Claude Platform's interface for prompting a model directly, through the Claude API on API version `2026-10-21`. This request returns a 400 error:

```python
import anthropic

message = anthropic.Anthropic().messages.create(
    model="claude-opus-5-6",
    max_tokens=1024,
    temperature=0.2,
    messages=[{"role": "user", "content": "Hello, Claude"}],
)
```

*First guess.* One developer suspects that the Messages API does not cover `claude-opus-5-6`. Another proposes moving the workload to Microsoft Foundry in case model coverage is wider there.

*Why both ideas miss.* The Messages API has the status "Available" for all models on every platform that supports it, and no model or platform is listed as an exclusion. Seven platforms support it:

- Claude API
- Amazon Bedrock
- Amazon Bedrock (bedrock-runtime)
- Claude Platform on AWS
- Claude Models on Google Cloud (Anthropic managed)
- Claude Models on Google Cloud (Google managed)
- Microsoft Foundry

Microsoft Foundry and the Claude API carry the identical entry: "Available", all models. A move between the two would not change the listed support for the Messages API.

*Actual cause.* The request sets `temperature`. Starting with API version `2026-10-21`, sending `temperature`, `top_p` or `top_k` returns a 400 error on every model.

*Fix.* Remove the parameter and guide Claude through the prompt instead:

```python
message = anthropic.Anthropic().messages.create(
    model="claude-opus-5-6",
    max_tokens=1024,
    messages=[{"role": "user", "content": "Hello, Claude"}],
)
print(message)
```